The `testdino-releases` skill, part of the TestDino plugin in the GitHub repository anthropics/claude-plugins-community, closes with four examples of good requests for it:

- list releases in a project
- show details for release MS-12
- create a sprint or iteration release
- update release dates or status

`MS-12` in the second example is a counter-style release ID, one of the two forms the `releaseId` parameter accepts.